A developer at a company selling a Claude-based podcast editing app created a staff organization, and the Verification Portal said the retention setting would be copied over. She keeps asking colleagues whether it has finished, with no clear answer.

The Claude Console shows the status directly. For an internal organization, the separate staff organization used to get the beta Enterprise Frontier Safeguards (EFS) feature, she checks Legacy zero data retention (Legacy ZDR) this way:

1. Switch to the internal organization in the Console.
2. Reload its Data retention page at platform.claude.com/data-controls/retention.
3. Look under **Policy for new workspaces**.

Once Legacy ZDR is on, **Legacy ZDR** replaces **Anthropic managed** in that spot. While the page still reads **Anthropic managed**, it isn't on yet. If it doesn't turn on, she should ask the company's Anthropic account team.